General access is the setting in a Claude project's "Share" menu that switches the project between public and private on Team and Enterprise plans. The creator opens the project and clicks "Share" to the right of the project name. Selecting "Only people invited" makes the project private, and selecting "Everyone at [your organization]" makes it public, assuming public projects are enabled for the organization. The switch can be made at any time, in either direction.